**Q: I already connected Amplitude on my own claude.ai account. Doesn't that mean Claude Tag has Amplitude for everyone in our channels now?**

No. Your own Amplitude connector on claude.ai and the Claude Tag Amplitude connector are two separate things. The personal one belongs to you as a member and applies in your one-to-one DMs with Claude. Claude can also use it in a channel, but only for your own tasks, and only after you allow it.

For teammates to ask Claude analytics questions in a channel, an admin adds the Amplitude connector in Claude Tag. Claude holds that connector for the organization, with its own credential, and can use it in each channel where it is turned on.